Before CITE-seq data (RNA plus surface proteins) can be loaded, filtered and modeled with totalVI, five imports are needed. The alias `sc` refers to `scanpy`, `md` refers to `mudata`, `np` to `numpy` and `pd` to `pandas`, while `scvi` keeps its own name.

```python
import scvi
import scanpy as sc
import mudata as md
import numpy as np
import pandas as pd
```

These imports form the Prerequisites block of `citeseq_totalvi.md`, a reference in the scvi-tools skill of Anthropic's Bio-Research plugin.